**Prerequisites for OAuth sign-in through an MCP tunnel**

OAuth sign-in through an MCP tunnel in Claude Enterprise has three prerequisites. The first is a running tunnel, set up with Helm or Docker Compose, whose configuration you can edit and which has a route to the MCP server. The second is an Owner, meaning someone with the Owner or Primary Owner role, who adds the MCP server's connector. The third is the authorization server's metadata, which is usually served at `/.well-known/oauth-authorization-server` or `/.well-known/openid-configuration`.